A Claude Platform user profile that is attached to a workspace can't be deleted right away. `DELETE /v1/user_profiles/{id}` returns a `400` until you have archived every workspace that has the profile attached. There are two ways to archive: use the Admin API, which requires admin access, or archive the workspace in the Claude Console. After that, delete the profile.